**I can parse the user's yes or no. How do I hand that decision back to Claude Code from my channel server?**

Emit a `notifications/claude/channel/permission` notification with the request ID and a `behavior` of `'allow'` or `'deny'`, then return. In TypeScript, where `m` is the match from your verdict regex (`m[1]` the word, `m[2]` the ID):

```ts
if (m) {
  await mcp.notification({
    method: 'notifications/claude/channel/permission',
    params: {
      request_id: m[2].toLowerCase(),
      behavior: m[1].toLowerCase().startsWith('y') ? 'allow' : 'deny',
    },
  })
  return
}
```

The `return` matters: it stops the same text from also being forwarded to Claude as a chat message. Run this only after checking the sender. Claude Code channels are in research preview.